Space in the processing queue of Claude's Message Batches API is measured item by item, not batch by batch. A Message Batch with thousands of parts adds thousands to the count against the queue limit, and each part keeps its place until the model has successfully processed it. The unit being counted, one part of a Message Batch, is called a batch request.